**Q: I saw something called droplinked in the Claude marketplace. What is it actually for?**

droplinked is a plugin listed in the Claude marketplace, and its listing states the purpose this way: "Discover and verify products across droplinked's KYB-attested merchant network." The plugin therefore covers two jobs. One is finding products offered by merchants in droplinked's network, and the other is verifying them. The scope is droplinked's own network of merchants, which the listing describes as KYB-attested. The tool names reflect both jobs: `find_inventory` and `find_merchant` are named for discovery, while `verify_brand_attestation` is named for verification. The marketplace page offers an "Add to Claude" option for the plugin.